Ploy, an AI marketing platform available as a Claude marketplace plugin, is operated from the Claude conversation itself. A user starts a task there, checks on its progress, and gives Ploy feedback directly in the same conversation. Afterward the user reviews the results. Publishing comes last: site updates or growth workflows are published when the user is ready to do so.